How does Anthropic know which of your customers a given Claude API request was made for? It knows from an ID that you send with the request. A reseller with a gateway, for example, would set up a separate profile for each developer it serves and attach the matching ID to all requests made for that developer. Those per-customer profiles are user profiles, and the customers they represent are called end customers.